**Finding out which Claude Tag commands your workspace has**

A command that works in one workspace may be missing in another, since Claude Tag commands can be enabled per workspace. To see what is actually available where you are, ask Claude directly instead of relying on a list from elsewhere. The way to ask is `@Claude !help`, sent alone with no added words, and the reply names the commands Claude understands in that workspace.